For a chess club's site, a Python script turns a full tournament's game records into move-by-move commentary. The developer wants the longest commentary that fits and would rather not set up streaming.

The Anthropic Python SDK requires streaming for `max_tokens` above roughly 21k, so 20000 stays under that threshold. If the large input leaves less room than that, the Claude Messages API ends the response with `model_context_window_exceeded`, meaning the context window filled before `max_tokens` was reached:

```python
client = anthropic.Anthropic()

response = client.beta.messages.create(
    model="claude-opus-5-6",
    max_tokens=20000,
    messages=[{"role": "user", "content": game_records}],
)

if response.stop_reason == "model_context_window_exceeded":
    print("Response reached model's context window limit")
```

The commentary received is valid but should be treated as truncated. Claude 4.5 and later models can return this stop reason, while earlier ones need the `model-context-window-exceeded-2025-08-26` beta header.